Solvers of a cryptic crossword helper can drag a slider from quick hints to deep analysis at any moment, even before typing anything. The developer knows that operator instructions inside the Messages API `messages` array have strict positions, so she built a queue that delays slider changes until a user message arrives.

That queue isn't needed for effort changes. Mid-conversation system messages, available on select models, have looser rules when a `system` message has empty content and only sets the effort level. Such a message renders nothing at its position. It can come first in `messages` or follow any turn, unlike a message carrying `text`, `tool_addition` or `tool_removal` blocks.

Two limits remain. The message goes after everything already sent. And if it sits next to another `system` message that carries content, the stricter placement rules apply to the whole group.